"The training set for portfolio judgment" is how finished cases are described in the Litigation Counsel Plugin (`litigation-legal` in anthropics/claude-for-legal). For that reason, a matter that has been closed is meant to remain in the `matters/` portfolio folder and is not supposed to be removed. Both the phrase and the instruction against deletion come from the plugin's `matters/_README.md`.